**Q: I assume updating a Zoom Room in the Zoom Phone API is a PUT on the room's path, like a full replace. Correct?**

It is PATCH, not PUT. The path `/phone/rooms/{roomId}` in the Zoom Phone API is listed with three methods. GET (`getZoomRoom`) gets a Zoom Room under a Zoom Phone license. PATCH (`updateZoomRoom`) updates a Zoom Room under a Zoom Phone license. DELETE (`RemoveZoomRoom`) removes the Zoom Room from a Zoom Phone account, and its operation ID starts with a capital R, unlike the other two. This list comes from the endpoint inventory in the Zoom plugin's rest-api skill (anthropics/knowledge-work-plugins), whose base URL is `https://api.zoom.us/v2`.